Skills in Claude for commerce, the open-source blueprint for commerce agents on Claude, number five per agent. For the shopping agent, which customers use inside an app, they load on demand and cover search and discovery, purchase research, planning toward a goal, customer care, and memory and personalization. For the merchant agent, which supports the people running the store, they cover performance insights, inventory and operations, catalog and listings, pricing and promotions, and marketing campaigns.